"Missing webhook event" is a failure listed in the fallback matrix of the Zoom plugin's distributed meeting architecture (anthropics/knowledge-work-plugins). The primary response is to detect the gap via reconciliation lag, that is, stored meeting state that has fallen behind. The fallback is to poll the Zoom REST API and repair the projection, the locally stored view of the meeting that webhook events normally update.